Clicking Stop in Wei's desktop app should update the status bar at once, yet it lags by a couple of seconds on macOS and longer on Windows. The app uses the TypeScript Agent SDK with a custom `spawnClaudeCodeProcess` function, and the status update hangs on the `signal` field of `SpawnOptions`.

That delay is by design. Once `Options.abortController` aborts, the SDK first closes the process's stdin so the CLI can shut down cleanly. It aborts `SpawnOptions.signal` up to about two seconds later, or up to seven seconds later on Windows. For an immediate reaction, Wei's spawn function can listen on the app's own `Options.abortController.signal`, reached from the enclosing scope.

```typescript
import { spawn } from "node:child_process";

const abortController = new AbortController();

const options = {
  abortController,
  spawnClaudeCodeProcess: ({ command, args, cwd, env, signal }: SpawnOptions) => {
    abortController.signal.addEventListener("abort", () => console.log("Stopping"));
    return spawn(command, args, { cwd, env, signal });
  },
};
```